**Every event lands in the same table**

A theater lighting tool lets Claude work on cue files and logs the activity in three tables: reads, creations, and edits. The router keys on each response block's `type`, and all events end up together.

With Claude's code execution tool, every file operation comes back in the same outer block, `text_editor_code_execution_tool_result`. The distinguishing value sits one level down, in `content.type`:

| Command | Inner `content.type` |
| --- | --- |
| `view` | `text_editor_code_execution_view_result` |
| `create` | `text_editor_code_execution_create_result` |
| `str_replace` | `text_editor_code_execution_str_replace_result` |

The router should use the outer type only to recognize a file operation, then branch on the inner type to pick the table. The file's `path` is not among the result fields; it is in the `input` of the `server_tool_use` block whose `id` matches the result's `tool_use_id`.